**Q: So I've got this fire-and-forget setup: a TypeScript `WorkPoller` spins up a fresh sandbox for each Claude Managed Agents session and loops straight back. What has to happen inside that sandbox when the work wraps up?**

The worker in the sandbox has to post the stop signal when the session's work ends. Two prebuilt options do that: the CLI command `ant beta:worker run`, which handles one claimed session and exits, and the `EnvironmentWorker` method `handleItem()` (`handle_item()` in Python, `HandleItem()` in Go).

On the poller side, set `autoStop` to `false`. It defaults to `true`, so the poller would otherwise post the stop as soon as your loop body finishes, which here means right after the launch. Self-hosted workers are part of the Managed Agents beta (`managed-agents-2026-04-01`).